**Q: I saw a figure of 550,000 hours saved with Factory's Droids. That's what a single customer saved, isn't it?**

No, that number is a total across all of Factory's customers. In Anthropic's case study on Factory, the company estimated that its Droids, Claude-powered systems that automate software development tasks, had saved approximately 550,000 hours of development time across its whole customer base. The per-organization figure is much smaller: on average, each organization saved about 2,300 hours, which translated to a 20% reduction in development cycle time. The 550,000-hour total is Factory's own estimate and is stated as approximate.